Grok Build, an AI coding platform powered by Claude, is pitched in its Claude Marketplace listing as a way to build an "AI software factory". The same line says the platform is "trusted by the world's most demanding engineering organizations". Both phrases come from the listing's own description of the product, and the statement about trust is the listing's claim.